**Firewall ticket. What does the Claude Code CLI itself need outbound for inference on Claude for Government?**

Allow the Claude for Government gateway address over HTTPS on port 443. That address is set in the managed settings that connect the standalone Claude Code command-line tool to Claude for Government, and the tool uses it for three things: sign-in, organization settings, and model inference.

The gateway isn't the whole ticket. Sign-in finishes in the user's browser, which needs the Claude for Government host, its sign-in service, and your agency's identity provider. The tool also reaches the address of each connector an administrator applies to **Claude Code**, plus the connector's sign-in service when it uses OAuth. This answer covers the standalone tool, not Code sessions inside Claude Desktop.